A structural biology student named Tobiah kept juggling windows: one for his conversation with Claude, another for whatever program could display the results. He wanted to poke at a figure while still asking questions about it.

The interactive viewers in Claude Science are built for this. They show scientific results beside the chat, covering single-cell maps, gene expression, proteins, molecules, genome tracks and animations, and a person can ask Claude about what appears in them. Getting there takes three steps. Tobiah first adds Claude Science to Claude. He then opens a chat on a computer, since a phone or tablet shows only a picture of the result or its text. Finally, when Claude's answer includes a result, he selects it, and the viewer appears next to the conversation.